**How do I attach a phone number to an SMS campaign in Zoom, and later take it off again?**

Use the SMS Campaigns tag of the Zoom Number Management API. The Zoom plugin's reference in Anthropic's `anthropics/knowledge-work-plugins` repository puts both actions on one path: POST assigns a phone number to the campaign (`assignCampaignPhoneNumbers`) and DELETE unassigns it (`unassignCampaignPhoneNumber`).

```
POST   /number_management/sms_campaigns/{smsCampaignId}/phone_numbers
DELETE /number_management/sms_campaigns/{smsCampaignId}/phone_numbers
```

The tag's other two operations read campaigns. GET `/number_management/sms_campaigns` lists SMS campaigns (`listAccountSMSCampaigns`), and GET `/number_management/sms_campaigns/{smsCampaignId}` gets a single one (`GetSMSCampaign`).